Setting `workflows` to its disabled form switches off dynamic workflows, the ability to start workflow runs, on a Claude Managed Agents (beta) agent of type `multiagent_20261001`:

```
workflows: {"type": "disabled"}
```

Use it when the user has said that workflows should not be used, or has asked for the agent's cost to be kept down, since every agent in a run uses tokens. Simple agents should have workflows left off as well. On this type the default is enabled, so the value has to be sent.